Claude Whiteboards is a beta feature that gives you a shared board for thinking through ideas with Claude. You supply ideas by talking, typing, or sketching, and Claude arranges them into diagrams, flows, and groups drawn with shapes, arrows, and sections. Each whiteboard is an artifact that you, your team, and Claude work on together. Every board you create is saved in the Artifacts tab.